**Q: What can the customer-facing agent in commerce-agents actually do, and what do we have to write to hook it up to our store?**

The shopping agent in anthropics/commerce-agents searches, compares, plans, fills the cart, answers order and policy questions, and remembers what a customer tells it. Its behavior is organized into five flows, which are the skills found in `shopping-agent/skills/`. Your part is the connection to your own data: a deployment implements `StorefrontBackend`, defined in `shopping-agent/core/shopping_agent/backend.py`, over its catalog, cart, order and policy systems. Filling the cart is not the same as buying, though. The agent's `checkout` renders the cart for the host application to complete, and nothing places an order or charges a card.